**Exercises: is this compaction boundary valid?**

On-demand compaction (Claude API, beta `compact-2026-09-04`) splits a conversation into summarized messages, which a signed `compaction` block replaces, and kept messages, which follow the block. Decide each case before reading the answer.

**1.** The summarized messages end with a `user` turn, and the first kept message is the `assistant` reply to it.
*Valid.* The roles differ, so the API would not merge the two messages.

**2.** The summarized messages end with a `user` turn, and the first kept message is a second `user` message.
*Invalid.* A first kept message with the same role as the last summarized one would be merged into it.

**3.** The first kept message has `role: "system"`.
*Invalid.* The API would merge that message into the last summarized one too.

**4.** A sent request held messages 1 to 20. To save input, the harness compacts only messages 1 to 16 and then keeps everything from message 21.
*Invalid.* Kept turns must begin immediately after the summarized messages. This is the reason the compaction request carries exactly the `messages` of a request already sent.

**5.** The final assistant turn in the compaction request is a tool call with no result yet.
*Rejected by the API.* Send the tool results first, then compact.

**6.** A key decision appears only in a `thinking` block at message 8, inside the summarized range, and the request uses custom `instructions`. Can the summarizer read it?
*Yes.* The on-demand summarizer reads the whole conversation, earlier thinking included, with or without custom `instructions`. Threshold compaction differs here: with custom instructions, on models with preserved thinking, it leaves earlier thinking out.